`crm-get-started` is the setup skill in Windsor.ai for CRM, a plugin in the Claude marketplace. Its stated job is to set up the plugin and get the user to a first answer. That includes signing in to the Windsor.ai CRM MCP (Model Context Protocol) server and connecting or reconnecting a customer relationship management system: HubSpot, Salesforce, Pipedrive, GoHighLevel, Zoho CRM or ActiveCampaign.